A publisher of board games uses an assistant on the Claude API to hunt for contradictions in rulebooks. The developer hopes one request flag will make it split big checks among parallel helpers for a whole playtest session.

Claude Platform has no such API parameter. Anthropic's example calls this behavior an orchestration mode, a session-level switch, and assembles it from three documented pieces:

1. A documented effort value on each request; the Python example uses `xhigh`.
2. Mid-conversation system messages that announce the mode, refresh it and end it. These work only on models and platforms that support them.
3. A Workflow tool description granting standing consent: while the mode is on, the model should author and run a workflow for every substantive task without asking first.

Fan-out multiplies token usage, so the rulebook assistant should use the mode only for checks that justify the cost.